**Spend caps on a live Linked billing app**

A live Linked billing app (Claude Platform OAuth, beta) makes the customer's monthly spend cap optional. On the approval page the amount field starts empty and **Continue without a limit** is offered. The cap has no practical maximum and can be removed in the Claude Console. A cap that a customer saved while the app was in testing stays in place after the app goes live, and the customer can then raise or remove it.